# How SSH remote sessions in Claude Desktop sign in to Amazon Bedrock

In an SSH remote session, two machines are involved: the device, where Claude Desktop runs, and the SSH host, where the Claude Code engine runs. When the deployment uses Amazon Bedrock, the engine can sign in with an AWS profile that is kept on the host. Users can also resume a Claude Code session that is saved on the host. Signing in with the host's profile requires Claude Desktop 7.37095.0 or later and a host that runs Linux or macOS.

## What crosses to the host

With a named profile, the device's AWS credentials never leave the device. From the profile, Claude Desktop sends the host two things only: the profile's name and the folder that holds the AWS files. The engine finds the profile of that name on the host and signs in with it, in the AWS Region that the Claude Desktop configuration sets.

Some settings outside the profile still go to the host: the `inferenceCustomHeaders` value, and the endpoint and headers of the telemetry collector.

## What the device keeps doing

The profile on the device remains in use. Session titles, tasks, and the connection test all rely on it, even when the engine is signed in through the host's profile.

## Other providers and sign-in methods

From Claude Desktop 20.12914.0, the same setup applies to an AWS profile on Claude Platform on AWS. The steps are unchanged except that the profile receives that provider's permissions in place of those for Amazon Bedrock. In-app AWS sign-in through IAM Identity Center works differently: on either provider, users sign in on the host instead.